# Sessions in Claude Code

Claude Code organizes your work into sessions. A session is a saved conversation that belongs to a project directory, and Claude Code keeps it on your machine. Having the conversation saved lets you do three things: pick up where you stopped, branch off to test another approach, and move back and forth between tasks.

Saving happens continuously. While you work, Claude Code writes the session to a local transcript file, so you can come back to it after quitting the CLI or after running `/clear`.

Two commands cover the common ways back in from the shell:

```bash
claude --continue   # reopen the latest session in this directory
claude --resume     # choose a session from the session picker
```

`claude --continue` takes you straight to the most recent session in the current directory. `claude --resume`, given no argument, opens the session picker so you can select one.

When Claude Code loads a conversation from its transcript, the history comes back with it: the messages, the tool calls, and the results of those calls. A session may have been compacted, meaning earlier conversation was replaced by a summary. In that case Claude continues from three pieces: the summary written by the last compaction, any messages that compaction left unsummarized, and all messages added afterward.

A CLI session is also reachable outside the terminal. The Claude Code extension for VS Code shares conversation history with the CLI, and the desktop app is able to resume a session that you started in the CLI.